**Q: Can I build a live "tokens this minute" ticker off Claude's usage report with `bucket_width=1m`?**

No. The legacy Usage and Cost API for Claude Console organizations groups data into fixed intervals called time buckets, and it returns a bucket only after that bucket has ended. With `1m` buckets the current UTC minute is missing. With `1h` you don't get the current hour, and with `1d` you don't get the current day.

The same rule shapes `/v1/organizations/cost_report`, whose data is daily. A UTC day appears there only once it is over, and the most recent day can still be incomplete. Label the display with the last finished interval, and treat the newest daily cost figure as provisional.